Upgrading a Python agent to SDK v1.0 or newer means client-side summarization in the tool runner is gone, because that release removed the `compaction_control` parameter. A Claude API conversation that grows long can instead be compacted on the server when it reaches a token threshold, and this works together with the Python tool runner. The edit that does it is `compact_20260112`, included in the `context_management` parameter of the request.